A language-tutoring platform has paid for prioritized capacity on the Claude API, so its engineer removed the code that paced outgoing calls. During an evening class surge, some requests were declined even though the prioritized allowance still had room.

The platform's commitment is for Priority Tier, a legacy service tier open only to organizations with an existing commitment, and it does not bypass rate limits. A request assigned to Priority Tier pulls from two pools at once: the Priority Tier capacity and the organization's regular rate limits. If servicing the request would exceed the rate limits, the API declines it. Spare Priority Tier capacity does not change that result. The engineer needs to keep total traffic, prioritized requests included, within the regular rate limits, so the pacing code goes back in.